# Pressmaster and Claude: stages of a product

Pressmaster (Pressmaster.ai) is a North American software startup building on the Claude Platform. Its founding bet was that the value of published ideas lies in the thinking behind them rather than in the writing, and that AI could draw that thinking out of founders and executives and render it across their channels. Anthropic's customer case study describes these stages.

**2023: early adoption.** The company began using Claude models before API access was available. CEO and co-founder Raoul Plickat recalled: "Even in those very early stages, we noticed that Claude had something unique when it came to content quality and depth."

**Launch: the questionnaire.** The first version of the product asked users a static set of questions and converted the answers into copy. It worked, but generic prompts led to generic output.

**The pivot.** "More and more users were asking for tools to help them create first-person content," Plickat said. Pressmaster moved to a dynamic system that builds a personalized model of how each user thinks about their domain.

**At the time of the case study: two models.** Claude Sonnet 4.6 did most of the content generation and reasoning. Claude Opus 4.6 was assigned the heavier reasoning, including research agents, workflows that combine multiple datasets, and structured analysis under complexity.

**The roadmap: autonomy.** Pressmaster was building toward outcome-driven workflows in which the system spots opportunities by itself. The example given is discovering a relevant podcast, generating a pitch briefing from the user's knowledge and perspective, and then coordinating the outreach. The case study attributes the feasibility of this direction to advances in Claude's agent orchestration and multi-step reasoning.